"It just didn't work" is all a design instructor hears when students describe a disappointing AI session on their poster project. She wants to give them a way to say which part of the collaboration went wrong.

Claude Academy's Teaching AI Fluency course supplies three lenses as part of its Description-Discernment loop, the practice of building shared context with AI through sustained conversation:

- **Product**: what is being created.
- **Process**: how the work is being approached.
- **Performance**: how the human and the AI are interacting.

All three are views of the same collaborative process. The instructor can ask a student to look at one poster conversation three times. First, was the poster itself described clearly? Second, what approach did the two take to develop it? Third, how did the student and the AI respond to each other along the way?